Staff at a city library use an assistant, built on Claude, that answers questions from the library's lending policy documents. A branch manager complains that whenever the assistant states a rule about renewals, she opens the documents and hunts through them herself to see whether the answer is really there.

The developer can turn on citations. With citations on, the app's users can check Claude's answers against the documents that the app supplied, so the manager has a way to verify a stated rule against the policy itself.

Citations are among the topics of the Claude Academy course on giving Claude the right context. Its lessons use the Messages API with Python code, and the developer should have made a first request before starting.